**`Options.managedSettings` (Claude Agent SDK for TypeScript)**

`Options.managedSettings` arrived in version 0.2.118 of the Claude Agent SDK for TypeScript. It gave embedders, meaning applications that build the SDK into their own product, a way to hand policy-tier settings to the CLI process that the SDK spawns. The settings are passed in memory. They do not outrank an organization's own controls: the CLI honors them below IT-controlled managed sources.